# Code Review: An Edit Tool for an MCP Server

A teammate submitted this draft for a Model Context Protocol (MCP) server built on version 1 of the MCP Python SDK. In it, `mcp` is a `FastMCP` server and `docs` is a dictionary from document IDs to text.

```python
@mcp.tool(
    name="edit",
    description="Edits."
)
def edit_document(doc_id, old_str, new_str):
    docs[doc_id] = docs[doc_id].replace(old_str, new_str)
```

**Comment 1: types and descriptions are missing.** The `@mcp.tool` decorator produces the JSON schema that Claude works from by reading type hints and pydantic `Field` descriptions. That is how a short decorated function stands in for dozens of lines of hand-written schema. Add a `str` hint to each parameter, and import `Field` from pydantic to describe them.

**Comment 2: the name and description are vague.** Both should say clearly what the tool does.

**Comment 3: the matching rule is unstated.** The tool relies on `replace()`, so the `old_str` description should say that the text has to match exactly, including whitespace.

**Comment 4: an edge case is unhandled.** Check for an unknown `doc_id` and raise a `ValueError` that names it.

The revision addresses all four comments:

```python
from pydantic import Field

@mcp.tool(
    name="edit_document",
    description="Edit a document by replacing a string in the documents content with a new string."
)
def edit_document(
    doc_id: str = Field(description="Id of the document that will be edited"),
    old_str: str = Field(description="The text to replace. Must match exactly, including whitespace."),
    new_str: str = Field(description="The new text to insert in place of the old text.")
):
    if doc_id not in docs:
        raise ValueError(f"Doc with id {doc_id} not found")

    docs[doc_id] = docs[doc_id].replace(old_str, new_str)
```